**QA test plan: App Attest in an iOS journaling app**

*Scope.* The app calls the Claude API from the device and authenticates with App Attest, which proves that an installation is a genuine build and earns it an access token. It uses the Claude for Foundation Models Swift package, a beta that requires the OS 27 betas.

**Test 1: environment.** Run every App Attest case on a physical device. Attestation can't be performed in the Simulator or on hardware without a Secure Enclave. Simulator runs authenticate with an API key, so they provide no evidence about App Attest.

**Test 2: destination.** Confirm that requests go to the Claude API at `api.anthropic.com`. App Attest authentication is available only for that destination.

**Test 3: first use.** Send a message from a device where the app has never used Claude. *Expected:* the package requests a challenge from Anthropic, attests with Apple's `DCAppAttestService`, and receives a token, all without attestation code in the app.

**Test 4: long session.** Send a message, wait 75 minutes, and send another. *Expected:* the second message succeeds. The first token expired after 1 hour and the package requested another automatically.

**Test 5: revocation drill.** Use a disposable app integration (the Console record that registers the app), because revocation is permanent.

1. Open the App integrations page at `platform.claude.com/keys/app-integrations`.
2. Find the test integration. The list spans all of the organization's workspaces, so read the **Workspace** column or narrow the list with the **Workspace** filter.
3. At the end of the row, open **More actions** (three dots), choose **Revoke**, and confirm.

*Expected:* the outstanding token is revoked and the device can't obtain another.